**Data exports and removed users in Claude Team and Enterprise**

Data exports run by the Primary Owner of a Claude Team or Enterprise organization still include the data of users who have been removed from the organization. Removing someone does not take their data out of those exports. One condition applies to Enterprise organizations specifically: the removed user's data remains subject to any custom data retention settings that have been configured.